Selecting a different email in the middle of a request can make Outlook close or reload the add-in's pane, which halts whatever Claude for Outlook was doing. The way to prevent this is to pin the pane first and send the request second. Look at the top of the Claude pane for the pin icon and select it. With the pane pinned, it stays open across emails and Claude can keep working as you move around.